Logs from an insurance quoting agent show a response that stopped for tool use with this block, and the developer wonders whether Anthropic's servers will now pause for two minutes:

```json
{ "type": "tool_use", "id": "toolu_02", "name": "wait", "input": { "timeout_seconds": 120 } }
```

They won't. The agent uses async tools on the Claude API, where slow custom tool calls are acknowledged first and completed later, and it declared the wait tool (`"type": "wait_20261101"`). Claude calls that tool like any other tool that the application runs: the response's `stop_reason` is `tool_use`, and the application has to answer the block.

Claude sets `timeout_seconds` to limit this particular wait. The API doesn't act on the value, so the agent's loop applies it. The input is optional, so the handler must also cope with a wait call that leaves it out.